**Getting a stored thread immediately after a fallback**

If you want a Claude API message thread (beta) stored right away after server-side fallback produced a response, move the conversation to the model that answered. The new thread will stay on that model. Review your parameters before sending, because the API might refuse values carried over from the original request; the successful fallback attempt may have used other settings. To make the move, send a create request with no `fallbacks` parameter and with `model` set to the `model` named in the response's `fallback_message` entry, found in `usage.iterations`.